**Q: I opened one of my imported chats, typed a message, and got asked to "Trust and resume." Is this chat still connected to claude.ai?**

No. In Claude Desktop on 3P, where the desktop app routes inference through a third-party provider, the app asks for confirmation when you send the first message in an imported chat. Click "Trust and resume" to continue.

The reply then comes from the provider your organization configured, which can be Amazon Bedrock, Google Cloud's Agent Platform, Microsoft Foundry, or its own LLM gateway. It doesn't come from claude.ai. The imported chat is a one-time copy and doesn't stay in sync with claude.ai.